# Troubleshooting an MCP SEP pull request

These entries are for authors of a Specification Enhancement Proposal (SEP), the design document that proposes a change to the Model Context Protocol (MCP). The sponsor is the Maintainer or Core Maintainer who acts for the group backing the SEP.

**GitHub does not let me open a pull request on the specification repository.**
Ask one of the working group's leads or the sponsor to open it and name you as the author. Numbering works as it always does: the SEP number comes from that pull request.

**My PR was closed and the SEP says `dormant`.**
The Core Maintainers apply that status once a SEP has spent 180 days with no sponsor. It is not a rejection. To revive the proposal, find a sponsor and have the PR reopened, which puts the SEP in `draft`.

**A working group lead closed my SEP.**
WG Leads have the authority to triage in-scope SEPs and to close them. If you disagree, you can appeal to the Core Maintainers.

**The PR label and the `Status` field disagree.**
Trust the `Status` field in the SEP file, which is canonical. The matching label exists so that PRs can be filtered. Report the mismatch to your sponsor instead of fixing it yourself, because authors leave both `Status` and labels to the sponsor.

**My sponsor cannot push to my branch.**
A sponsor who has no write access sets the `Status` field through the author. The sponsor determines the value, and you apply the edit for them.